**Q: How big can the system prompt be when I update a Claude Managed Agents agent, and how do I remove it altogether?**

In the beta Update Agent endpoint (`POST /v1/agents/{agent_id}`), the `system` parameter holds the system prompt and accepts up to 400,000 bytes of UTF-8 text. That limit is counted in bytes. To remove the prompt, send an empty string or null.

The `description` parameter follows the same clearing rule and has a maximum length of 2048. This body clears both fields, one with each method:

```json
{
  "system": null,
  "description": ""
}
```

Leaving either key out of the request preserves its current value, so an update that touches only other fields keeps the prompt and description intact.